**Porting notes: moving a gated Claude agent from TypeScript to Go or C#**

A TypeScript service built on the Claude API SDK tool runner (beta) may block a risky tool, such as `send_email`, with a take-over. The code inspects the tool call in the message that the runner yields, decides to deny it, and sends two things itself: the assistant message and a `tool_result` for every call in it.

```typescript
runner.pushMessages(
  { role: "assistant", content: message.content },
  { role: "user", content: toolResults }
);
```

In TypeScript this keeps the function from executing, provided that `toolResults` answers all of the calls. A push that contains the assistant turn alone leaves the tools running.

The pattern does not port everywhere. A take-over can stop the function in TypeScript, Java, PHP and Ruby. The function still executes in Python and C#, and Go offers no take-over at all.

**Target: C#.** The nearest method is `runner.PushMessages(...)`, but a line-by-line translation sends the email anyway, because that call does not prevent execution. Move the approval check into the tool's `Run` method. When approval is refused, return a "user declined" result there and skip the real work.

**Target: Go.** `AppendMessages` looks like a counterpart, yet it neither takes control of the loop nor holds back the tool. The check belongs in the tool's handler.

A gate inside the tool's run function works in every SDK that has the runner, so a team that expects more ports can restructure the TypeScript version the same way before translating it. Code that keeps a take-over should also limit the number of turns.